A request like "roll up all our USDC" names an asset class, yet each TRES Finance rollup rule (a consolidation of repetitive sub-transactions) applies to a single asset key. For class-scoped requests, an initial grouping on `asset__asset_class__symbol` is allowed for prioritizing. Expanding every promising class into its actual keys is mandatory, and each (wallet, assetKey, platform, direction) combination gets its own proposed rule. So that the user can see covered and uncovered variants, Claude's report lists sibling keys on the same wallet. The tres-rollup-rules skill in the TRES Finance plugin for Claude Code calls this the asset-class bridge.